**Applying one rule for Claude to many Slack channels**

A rule that Claude should follow in more than a single channel is set in Claude Tag admin settings, not channel by channel. The people able to write it are an organization Owner or, at the level of a workspace, a Claude Tag admin. To cover each channel in one workspace, use **Workspace instructions**. To cover channels throughout all of Slack, use **Slack instructions** instead.